`enableHD` and `enableFullHD` are the two video quality options of `ZoomMtg.init()`, the call that initializes the Zoom Meeting SDK Web Client View. `enableHD` enables 720p video, and its default is `true` in version 2.8.0 and later. `enableFullHD` enables 1080p for webinar attendees and is `false` by default. Both are booleans in the Zoom plugin's `zoom-meeting-sdk-web-client-view` skill.

```javascript
ZoomMtg.init({
  leaveUrl: '/meeting-ended',
  enableHD: true,
  enableFullHD: false
});
```